Resources and strategic priorities in a life sciences organization sit with the CEO, CFO and COO. Research realities are understood by the CSO, VP of R&D and Head of Computational Biology. The path to submission belongs to the VP of Clinical Operations, Head of Regulatory Affairs and Head of Clinical Data Management. Infrastructure and security fall to the CIO and CISO, while adherence to Good Practice (GxP) and regulation rests with compliance and quality teams. Winning the backing of these groups, among others, for AI adoption is what Anthropic's Enterprise AI Transformation Guide for Life Sciences calls stakeholder alignment.